**Our stage definitions are pretty specific, and my manager likes the review laid out a certain way. How do I get Claude Cowork to respect both?**

Put two reference documents in the working folder, the folder on your machine that Claude Cowork reads from and writes to. The first is your stage exit criteria, for example `stage-exit-criteria.pdf`. With it there, Cowork scores stage hygiene against your team's own definitions. The second is last week's review doc, for example `review-doc-W16.docx`. That one shows Cowork the format your manager already expects, and the new review follows it. Keep both next to this week's pipeline export when you run the pipeline review prompt.